**Choosing a pace for digitizing birdwatching notebooks**

A birding club's volunteer developer plans to convert decades of transcribed field notes into structured sightings, using Claude Opus 5.6 on Amazon Bedrock. Every request carries the same JSON output schema (species, date, place, count), so the plan is to launch as many parallel workers as the laptop allows.

A single schema is not enough protection here. Claude Opus 5.6 and Claude Sonnet 5.6 give each organization a share of time for compiling JSON output schemas, and in four setups that share is more likely to run out even with one schema:

- Amazon Bedrock
- Vertex AI
- HIPAA readiness
- a customer-managed encryption key

In these setups the advice is to send requests more slowly, so the club runs fewer workers. If the limit is hit anyway, Bedrock and Vertex AI return a 529, whereas the Claude API returns a 429 with `schema_compilation_rate_limit_exceeded`; the request can be retried later.